design-space-explore, a skill in the Claude for Manufacturing plugin, has a single CAD implementation, Fusion, placed behind one interface. The file `reference/cad-adapter.md` describes that interface and also covers the connector behaviors that break a naive script. On the manifest that describes the generated variants, the skill records the backend as `cad_backend`. The purpose of that field is to let a second CAD connector drop in later without a contract change.